An empty reply from a request that compiled and went out cleanly has a simple possible cause in Go programs that call the Claude API. The Anthropic Go SDK never confirms that required body or query fields have values before sending. A forgotten token limit therefore travels as `0`, a number the API can take and answer with no output. The field to inspect is `MaxTokens` in `anthropic.MessageNewParams`, which is missing here:

```go
message, err := client.Messages.New(context.TODO(), anthropic.MessageNewParams{
	Model:    anthropic.ModelClaudeOpus5_6,
	Messages: messages,
	// MaxTokens is missing, so it is sent as 0
})
```